**Q: I mix up tool search and programmatic tool calling constantly. They came out together, right? What separates them?**

They did arrive together, both launching in beta on November 24, 2025, but they solve different problems.

The tool search tool deals with how many tools you have. Claude dynamically discovers and loads tools on demand from a large tool catalog.

Programmatic tool calling deals with how tools get invoked. Claude calls tools from within code execution, which reduces latency and token usage in multi-tool workflows.

A big catalog points to tool search, and a workflow that involves multiple tools points to programmatic tool calling. As of February 17, 2026, neither feature required a beta header on the Claude API.